A security engineer has a week of logs from several agents and too little time to read them. She wants to know whether any agent overstepped, with evidence.

`CMA_agent_security_review.ipynb`, a Claude Managed Agents notebook in anthropics/claude-cookbooks, builds an after-the-fact security review of finished agent sessions. She first describes what each agent may do. She then turns Managed Agents sessions, Messages API logs or Agent SDK logs into transcripts, and flags what looks off with rules in code.

Next, Claude reviews each session in a dynamic workflow whose custom tool calls her own code checks. The result is a ranked report with quoted evidence that she can act on. Parts 1 and 2 of the notebook run offline.